# How to trace a file through the Claude Compliance API activity feed

A file's upload and deletion both appear in the feed at `GET /v1/compliance/activities`, and both records share one required key, `claude_file_id` (for example "claude_file_01HX...").

**1. Fetch the two file activity types.** Keep paging until `has_more` is `false`.

```http
GET /v1/compliance/activities?activity_types[]=claude_file_uploaded&activity_types[]=claude_file_deleted
```

**2. Find the upload.** The `claude_file_uploaded` activity records that a file was uploaded. Note its `claude_file_id`. If the file was uploaded to a project, the optional `claude_project_id` holds the project ID.

**3. Work out which chats used it.** The optional `claude_chat_id` is filled only when the chat was known at upload time. In the upload-then-attach flow, where the file is uploaded first and attached afterward, it is null. To see which chats the file was later attached to, call:

```http
GET /v1/compliance/apps/chats/files/{claude_file_id}
```

**4. Resolve the name separately.** The `filename` field on `claude_file_uploaded` is deprecated and no longer populated. The feed carries the object ID, and you resolve the name through the Compliance API.

**5. Check for a deletion.** A `claude_file_deleted` activity with the same `claude_file_id` records that the file was deleted. Its `filename` field is also deprecated and no longer populated, and the name can't be looked up once the file is deleted. A report that needs readable names therefore has to complete step 4 while the file still exists.